**The label and the filter field claimed by MCP Events**

Beyond method names, the Model Context Protocol (MCP) Events extension claims one label and one filter field so that they stay its own. Within the notification filter of a `subscriptions/listen` request, the field set aside for Events is named `eventsListChanged`. The label that belongs to the extension is written `io.modelcontextprotocol/events`. These two identifiers are listed among the reservations of SEP-3415 (created 2026-10-05, Final), the proposal that defines event subscriptions for MCP clients.